A bookkeeper submits a charge for printer paper and gets back one category from the list that the software's developer defined. Elsewhere, a visitor browses an online catalog and sees descriptions generated from the seller's product data. These two Claude-based products, expense categorization and product descriptions, are both non-promptable on Claude Platform, which classifies offerings by what end customers can do. The reason recorded for each of them is "fixed output".